**Q: We have a Python worker and a TypeScript API, both on the Claude Agent SDK. Since each SDK has a Postgres session store example, I can point them at the same table, right?**

Not as they ship. Both are reference `SessionStore` adapters for saving transcripts, but their schemas differ in three ways. The Python adapter's table is `claude_session_store`, while the TypeScript one defaults to `claude_session_entries`. For the main transcript, Python stores `''` in the subpath column, and TypeScript uses `NULL`. Python records time as `mtime` in epoch milliseconds, and TypeScript stores `created_at TIMESTAMPTZ`.

To share one Postgres table between the two SDKs, settle on a single schema first. After changing your Python copy, check it with `run_session_store_conformance` from `claude_agent_sdk.testing`.